Terminals interpret escape sequences, so a control byte copied into a text file can change what a person sees on screen. A security report viewed that way must not carry such bytes, even when one really exists in the code that was scanned; in that case it gets described in words. Newline (`\n`) and tab (`\t`) are the only control characters permitted. This restriction on CLAUDE-SECURITY-RESULTS.md comes from the Claude Security plugin's `report-spec.md` for Claude Code.